**Can I tag projects that claude.ai made by itself?**

*We want a cost code on everything in our Claude Enterprise organization, and that includes projects a claude.ai feature created without anyone setting them up. Can the Admin API label those too?*

No. When claude.ai creates a project for a feature of its own, requests for that project to the Admin API's project tag endpoints return a `404` error. You can neither read nor set its tags through them.

Project tags are labels such as `cost_code` set to `CC-4410` that group usage and cost in reports, and the Admin API for them is in beta for eligible Claude Enterprise organizations. The endpoints support classic projects and projects in the new projects experience, but feature-created projects are an exception that a bulk tagging script should allow for.